Claude Platform lists OpenTelemetry tracing as stable, with supported models in five families:

- Fable: `claude-fable-5-2`, `claude-fable-5-1`, `claude-fable-5`
- Mythos: `claude-mythos-5-2`, `claude-mythos-5-1`, `claude-mythos-5`, `claude-mythos-preview`
- Opus: `claude-opus-5-6`, `claude-opus-5-5`, `claude-opus-5`, `claude-opus-4-8`, `claude-opus-4-7`, `claude-opus-4-6`, `claude-opus-4-5-20251101`
- Sonnet: `claude-sonnet-5-6`, `claude-sonnet-5-5`, `claude-sonnet-5`, `claude-sonnet-4-6`
- Haiku: `claude-haiku-5-5`, `claude-haiku-4-5-20251001`

The feature traces Messages API requests, tool uses, and Managed Agents sessions from the Claude API and the Anthropic SDK.